**Q: Reading through the Claude for Manufacturing repo: the intake skill's rule about naming skipped checks points to a shared file rather than standing on its own, right?**

Yes. The bid/no-bid reference of the `customer-inquiry-intake` skill in Claude for Manufacturing cites the plugin's shared file `shared/absent-is-not-zero.md`, using this relative path:

```
../../../shared/absent-is-not-zero.md
```

It invokes that file for the rule that a recommendation must name what it could not check, such as manufacturability when there is no capability profile, or comparable job costs when there is no cost history. A recommendation that omits this is called the failure the rule exists to prevent, because "it is confident in exactly the shape of a recommendation that checked everything." An estimator reading it could not tell that a check was skipped.